Orders at a pizza chain come in through a chat bot on Claude Haiku 5.5, which is made to call "add to basket" whenever a customer names an item. The developer wants Claude Sonnet 5.6 instead and wonders what is particular to starting from this Haiku model.

On top of the steps common to every starting model, the checklist for Claude Haiku 5.5 lists three. Forced tool use, meaning the mandatory basket call, gives way to `auto` with strict tools. An advisor that Claude Sonnet 5.6 rejects has to be swapped for another, and advice should be expected in encrypted form. Batch requests, such as the chain's weekly menu rewrites, are limited to 128,000 output tokens each.

Timing matters too. If reworking the basket tool changes the bot's tools or system prompt, the developer applies that change in new conversations.